A technical writer wants her research agent to browse a documentation site without ever submitting anything to it, while it both fetches from and sends to a Git server. Anthropic Sandbox Runtime (srt) has network rules on requests, named and written like its filesystem lists: `allowRead`, `allowWrite`, `askRead`, `askWrite`, `denyRead` and `denyWrite`. A read is a `GET` or `HEAD` request with no body, and anything else is a write.

```json
{
  "network": {
    "allowedDomains": [],
    "deniedDomains": [],
    "tlsTerminate": {},
    "allowRead": ["docs.example.com"],
    "allowWrite": ["git.example.com"]
  }
}
```

Because a write gets an answer too, the lists overlap. `allowWrite` covers reads, so the Git server needs no `allowRead` entry, and `askRead` and `denyRead` cover writes as well as reads.